**Reviewer's checklist for tear-sheet tables and footers**

A document generated with the tear-sheet skill from the S&P Global plugin in anthropics/financial-services can be checked against what two of its docx-js component functions, `createTable` and `createFooter`, produce.

*Do the table's rows alternate correctly?* The first body row has index 0 and is white. Odd-indexed rows are filled F2F2F2, and every fill is applied with `ShadingType.CLEAR`.

*Are the frame and padding right?* The table is 100% wide, all four sides of each cell carry a single size-1 border in CCCCCC, and cell margins are 40 top and bottom, 80 left and right.

*Why is a figure left-aligned?* `createTable` right-aligns a body cell only when two conditions hold: the cell is not in the first column, and this helper returns true.

```javascript
function isNumeric(val) {
  if (typeof val !== "string") return false;
  const cleaned = val.replace(/[,$%()]/g, "").trim();
  return cleaned !== "" && !isNaN(cleaned);
}
```

The helper deletes commas, dollar signs, percent signs and parentheses, then tests whether a non-empty number remains. A value of "(2.3%)" reduces to "2.3" and passes. A value of "$124.7B" reduces to "124.7B" and fails, so it sits on the left, as does anything in the first column.

*Is the footer exact?* A call such as `createFooter("February 23, 2026")` returns a docx `Footer` with two centered, italic lines at size 14 (7pt) in color 666666. The first line reads "Data: S&P Capital IQ via Kensho | Analysis: AI-generated | February 23, 2026". The second reads "For informational purposes only. Not investment advice."